The delete budget of the Compliance API belongs to the parent organization and is counted in addition to the shared limit of 600 requests per minute. It covers two calls:

```text
DELETE /v1/compliance/apps/projects/{project_id}
DELETE /v1/compliance/apps/chats/files/{claude_file_id}
```

The first counts when the project is in the new projects experience, and the second when the file is one of such a project's files. A 429 from this budget carries a `retry-after` of `1`, a minimum wait.